**Q: Every report our app generates with Claude gets reworked by hand to match the company template and brand colors. Is there a Claude API feature meant for house rules like these?**

Agent Skills suit this case. A Skill is a folder of instructions, scripts and resources, with a `SKILL.md` file at the top, that extends what Claude can do. Organizations use Skills to put brand formatting on documents, to shape notes and reports around company templates, and to run analytical procedures specific to the company.

Package your template rules as a custom Skill, upload it to your workspace, and list it in the `container` parameter of a Messages API request. The request must also include the code execution tool, which all Skills require. Any API key with access to that workspace can read, use and delete the uploaded Skill.